Drawing an architecture sketch for a home-renovation estimate tool, a developer ends up with seven kinds of Claude API object: agents, environments, skills, vaults, files, sessions and events. She is unsure which ones to handle from a terminal and which from code, and worries that a wrong pick will lock her out of something.

Claude Platform's tools divide along two groups. The control plane is the set of resources she defines and configures: agents, environments, skills, vaults and files. It suits the Anthropic CLI, `ant`. The data plane is what her application drives while it runs: sessions and events. It suits the SDK.

Nothing gets locked out either way. The CLI and the SDK hit the same API, so the choice decides where a call lives and leaves what is possible unchanged.